**Is there a way to keep Claude Code from being told which file I have open in VS Code? It's often irrelevant to what I'm asking.**

Turn off the Attach Open File setting in VS Code, which has the ID `claudeCode.attachOpenFile`. By default, the Claude Code extension sends the path of your open file automatically, and disabling this setting stops that. One exception remains. The file stays out only as long as your message doesn't include text you selected in it. If you highlight a few lines in that file and the selection goes along with your prompt, the file is no longer left out, even with the setting off.